An insurance-claims tool sends Claude tool definitions, a system prompt, a policy document, damage photos and a growing chat. Hoping to reuse as much processed input as possible, the developer plans to flag every single piece as reusable.

That plan exceeds a limit of Claude API prompt caching: one request can carry at most 4 `cache_control` breakpoints. A breakpoint marks the end of a prefix to cache, so markers belong at boundaries between stable and changing content.

Placement is flexible. A breakpoint can go on system text blocks, tool definitions, and message content blocks of type `text`, `image`, `tool_use`, `tool_result` or `document`. One marker on the last system block already covers tools and system together:

```json
"system": [
  {"type": "text", "text": "<claims instructions>", "cache_control": {"type": "ephemeral"}}
]
```

Three remain, for example for the policy `document`, the final `image` and the latest turn.